Handling every outcome of a Claude API Message Batch in Ruby takes three branches. Successful requests have a message to read, failed ones have an error type nested two levels down, and canceled or expired ones can share a fallback. The Claude Ruby SDK exposes the outcome as a Symbol on `entry.result`, which suits a `case result.type` statement:

```ruby
client.messages.batches.results_streaming(batch.id).each do |entry|
  result = entry.result
  case result.type
  when :succeeded
    messages[entry.custom_id] = result.message
  when :errored
    failures[entry.custom_id] = result.error.error.type
  else # :canceled or :expired
    other[entry.custom_id] = result.type
  end
end
```

`messages`, `failures` and `other` are plain hashes.